A developer building a log-analysis assistant for a game studio worries that one command could dump a huge crash log into the agent's view. She has started writing a wrapper that chops results into pieces and saves them to disk.

Claude Managed Agents already does this. When a tool returns more than 100,000 characters (roughly 25,000 tokens), the output is automatically offloaded to a file in the sandbox, the container where the session's tools run. The agent receives two things in place of the full result: a truncated preview and the path of the file. If the preview isn't enough, the agent opens that path with `read`, the file-reading tool in the built-in `agent_toolset_20260401`, and gets the full content. The long crash log stays available to the agent, and her wrapper is unnecessary.